Amara, a front-end developer moving into agent work, wants to know which files will appear in her folder if she lets Claude start a typed JavaScript project for her. For a TypeScript Claude Agent SDK application, the `/new-sdk-app` command from the agent-sdk-dev plugin in Anthropic's claude-plugins-official repository lays out a setup plan. After creating the project directory if it doesn't exist, it initializes the package manager:

```bash
npm init -y
```

The plan then sets up `package.json` with type "module" and with scripts, one of which is a "typecheck" script. It creates a `tsconfig.json` with proper settings for the SDK. The starter code goes in `index.ts` or `src/index.ts` and contains a basic query example, so Amara should look in either location for her entry point.